**What actually runs the app on a phone**

Before planning tests for a library's book-reservation widget, a QA engineer named Hassan asks what will display it when patrons use Claude on their phones, and whether the team needs a different design philosophy there.

The widget is an MCP App, an interactive interface that appears within Claude's conversation. On mobile, Claude renders these apps in a native WebView: `WKWebView` on iOS and `WebView` on Android. Those are the two environments his plan should cover.

The design principles stay the same as on web. What changes is the constrained viewport and touch-based interaction, which require specific adaptations. If the widget is an inline card, for example, it renders full-width in the conversation on mobile, every tap target should be at least 44pt, and content should adapt to narrower viewports without horizontal scrolling.